**Tools that keep working after the login is gone**

Priyanka writes release notes and has Claude Code pull material from a knowledge service. She notices something odd: she appears to be signed out of the service, yet Claude can still use its tools.

This is expected behavior for an MCP (Model Context Protocol) server that uses OAuth when the stored login has no refresh token, the credential that would let Claude Code renew an access token. When such a server rejects the stored token with `401 Unauthorized`, Claude Code connects once without any token. If the server answers, its tools work while Priyanka is signed out, and Claude Code deletes the rejected token.

A server may refuse the tokenless attempt too. In that case `/mcp` shows that the server needs authentication, and she signs in again by running `/mcp`, selecting the server and using its menu.